A RAG (retrieval-augmented generation) integration might be necessary for a Claude support chatbot that provides product information. The reason is that Claude must have the necessary information in its context to perform this task. In the car insurance example from Anthropic's customer support agent guide, the requirement applies to giving customers information about electric vehicle coverage.